**Q: EFS: generally available yet? And which contract covers it?**

**A:** Enterprise Frontier Safeguards (EFS) is in beta, so don't describe it as generally available in your planning documents. You get it under your agreement with Anthropic. Examples of that agreement include the Internal use only terms, the Commercial Terms of Service (https://www.anthropic.com/legal/commercial-terms), and the Service Specific Terms (https://www.anthropic.com/legal/service-specific-terms).

The beta status and these agreements also apply when a company that serves Claude to its own customers gets EFS for its internal organization, meaning the separate organization that its staff use for their own work with Claude.